**I use Claude daily and feel I've plateaued. Is there research on what people typically could do better?**

There is. Anthropic's AI Fluency Index report (February 2026), based on 9,830 Claude.ai conversations, treats AI fluency, meaning skill at collaborating safely and effectively with AI, as a matter of degree that most people can develop much further. It names three areas where many users could improve:

1. **Staying in the conversation:** treat Claude's first response as a starting point and refine it.
2. **Questioning polished outputs:** when something looks good, ask whether it's accurate, complete and soundly reasoned.
3. **Setting the terms of the collaboration:** tell Claude up front how you want it to interact with you.